An employment lawyer at a logistics company hesitates over a setup question. His team's drafting habits may shift next quarter, and he wonders whether today's answer will lock him in. The orientation in the `cold-start-interview` skill of the employment-legal plugin, from the anthropics/claude-for-legal repository, addresses this directly: "Everything you answer can be changed later."

The orientation also explains where his answers go. It says the plugin learns how the user actually works, meaning their practice, their risk calibration and their house conventions, and writes that into a plain-text file that the plugin reads from every time. That configuration file is stored at `~/.claude/plugins/config/claude-for-legal/employment-legal/CLAUDE.md`. He can answer according to how his team works now and revise the answers once the conventions change.